**`url` on an organization webhook endpoint**

`url` is the string field that says where Anthropic sends events for an organization webhook endpoint, a beta feature of the Claude API (beta header `webhooks-2026-10-07`). It must be HTTPS on port 443, with a public domain name and not an IP address. Two enabled organization webhook endpoints in one organization can't share a URL.

```json
{
  "url": "https://example.com/anthropic-webhooks"
}
```